An export from Claude to a connector (MCP server) can send data out even when the receiving side never acknowledges the full file. In that situation part or all of the file was transmitted and may remain at the destination, so the event should not be treated as if nothing left. The Compliance API marks it on the `claude_file_exported` activity by setting `destination_confirmed` to false; true means the destination confirmed receipt of the whole file.